Members of a Claude organization can ask its owners to add a connector once the organization has opted in to connector requests. When that opt-in changes, the Compliance API activity feed (`GET /v1/compliance/activities`) reports it inside a `ClaudeOrganizationSettingsUpdated` activity. If the organization had made no earlier choice, neither opting in nor opting out, the entry shows null as its `previous_value`. The `type` to look for among the activity's `updates` is `connector_requests_opted_in`.